SDK tiers are the classification that the Model Context Protocol (MCP) applies to its official SDKs, the libraries for building MCP servers and clients. An SDK's tier rests on three criteria: feature completeness, protocol support and maintenance commitment. The 2026-07-28 MCP documentation places each of the ten official SDKs in Tier 1, Tier 2 or Tier 3, and the SDK Tiering System gives the details of what each tier means.